Pine Labs Payments Assistant is a Claude marketplace plugin for querying a Pine Labs merchant account in plain language, and monitoring payment links is among its capabilities. It retrieves a payment link's details along with its current status. The retrieval works for an individual link, or it can be produced as a report covering a date range.